Grandparents using a family messaging app's assistant tend to write things like "what amount of pain reliever is right for my granddaughter," with no details about her. The developer has begun building a form that intercepts such messages before they reach Claude Opus 4.6.

Claude can ask for the details itself once the system prompt includes the medication dosing block, a snippet in `<medical_guidance>` tags that has Claude take a child's over-the-counter dose from the product's label. Every model's version of the block has Claude ask for both age and weight when neither is given. The version that covers Claude Opus 4.6 says:

```text
If neither the child's age or weight is given, Claude asks for both.
```

The Claude Sonnet 4.6 and Claude Haiku 4.5 versions say "age nor weight." The developer copies the full block for the model exactly as written.